An editor on a sell-side desk checks previews before they go out. He asks how an AI can be expected to get a revenue figure right when it was retrieved many steps before the final write-up.

The `earnings-preview-single` skill in the S&P Global plugin, in Anthropic's `anthropics/financial-services` repository, has Claude save raw tool data to files in `/tmp/earnings-preview/` during research. Before generating the HTML report in Phase 7, Claude must read all of those intermediate files back into context using `cat` commands, for example:

```
cat /tmp/earnings-preview/company-info.txt
cat /tmp/earnings-preview/transcript-extracts.txt
```

The skill treats the files, not memory of the earlier conversation, as the single source of truth for every number, quote and source URL in the report. It warns: "If you skip reading the files, the report WILL contain errors."